Cost and the need for engineers would have ruled out conventionally built HTML dashboards, given how many health facilities would each need unique visualizations. That was the assessment of Kristy Crabtree of the International Rescue Committee, who said the organization would not have taken that route. What allowed the team to prototype and adapt the tool itself, at a scale otherwise out of reach, was Claude.